**Q: Everything my agent does happens inside a web app: search, open a record, fill in a form. Is spinning up a whole desktop for Claude's computer use tool overkill?**

For that workload, Claude's browser use tool is the closer fit. Two things set it apart. Its member tools read and act on the webpage itself, and it doesn't need a full desktop environment. The computer use tool (`computer_toolset_20260801`) works at the desktop level, through screenshots and mouse and keyboard control. A practical test is whether the task ever leaves the page. Searching, opening records and filling in forms all stay inside webpages, which points to browser use. A task that also involves operating a desktop application is the kind of work that calls for computer use.